**Will a missed `/loop` wakeup still fire after a Claude Code background session restarts?**

*My background session was running a `/loop` and restarted late. I expected the overdue wakeup to run as soon as the session came back. Does it catch up?*

It does not. If a Claude Code background session restarts after its next `/loop` wakeup was due, that wakeup does not fire. Claude Code tells you so with this message, where `<time>` is how long after the due time the restart happened:

```
This session restarted <time> after its next /loop wakeup was due, so that wakeup will not fire
```

The deciding condition is the timing of the restart: the session came back after the moment at which the wakeup was due. When you see the message, don't wait for that wakeup to run.